To produce book-length game walkthroughs, a developer asks Claude Sonnet 5.5 for pieces and glues them together, because a single reply tops out at 128K tokens. Nobody needs the walkthroughs instantly.

The extended output beta on Claude Platform fits this job. It works in batches, where it raises the output ceiling to 300K tokens. That ceiling applies to Claude Opus 5.5, Opus 5, Opus 4.8, Opus 4.7 and Opus 4.6; Claude Sonnet 5.5, Sonnet 5 and Sonnet 4.6; and Claude Haiku 5.5. The developer can submit each walkthrough through batch processing with the beta and a larger `max_tokens`, remembering that thinking and text share that limit.

Model choice needs care here. Extended output is not available for Claude Mythos Preview, Opus 5.6, Sonnet 5.6, Opus 4.5 or Haiku 4.5, so moving from Claude Sonnet 5.5 to Sonnet 5.6 would lose the 300K ceiling.